Even with `AnthropicFullAccess` attached, an organization-admin script at a language-school network is turned away on one of its calls. That AWS managed policy grants `aws-external-anthropic:*`, so the developer has no broader permission left to try.

Permissions may not be the cause. Claude Platform on AWS maps each supported route to an IAM action, and its gateway denies any public API route that has no such mapping. The Admin API, which handles organization-level administration, is only partly present. Four route groups are available:

- Workspaces, under `/v1/organizations/workspaces`.
- External keys, under `/v1/organizations/external_keys`.
- Telemetry destinations, under `/v1/organizations/telemetry_destinations`.
- The Usage and Cost Analytics API, at `/v1/organizations/analytics/usage` and `/v1/organizations/analytics/cost`.

If the failing Admin API call belongs to none of them, it should be removed from the AWS version of the script.